For a meetup talk, a developer demos a board-game rules agent that looks up a rule, mulls it over and then looks up another. One slide summarizes the platform feature behind that pause, and the row labeled "data handling" is still empty.

The feature is interleaved thinking, Claude's reasoning between tool calls. Its data-handling status covers one endpoint, `/v1/messages`, and has two entries:

| Item | Status |
| --- | --- |
| HIPAA | Eligible |
| Zero data retention | Eligible (restrictions apply to Covered Models) |

An accurate slide keeps the two entries distinct. The HIPAA status is Eligible with no qualifier attached, while the zero data retention status carries the condition about Covered Models. The slide should also name `/v1/messages`, because that is the applicable endpoint for both statuses.